# Worked example: a failed weather request in a Ruby MCP tool

This example traces what the `get_alerts` tool does when the National Weather Service (NWS) API fails. The tool belongs to the Model Context Protocol (MCP) weather tutorial and uses the Ruby MCP SDK. Two of its shared helpers matter here (the third, `format_alert`, is omitted):

```ruby
NWS_API_BASE = "https://api.weather.gov"
USER_AGENT = "weather-app/1.0"

module HelperMethods
  def make_nws_request(url)
    uri = URI(url)
    request = Net::HTTP::Get.new(uri)
    request["User-Agent"] = USER_AGENT
    request["Accept"] = "application/geo+json"

    response = Net::HTTP.start(uri.hostname, uri.port, use_ssl: true, read_timeout: 30) do |http|
      http.request(request)
    end
    return unless response.is_a?(Net::HTTPSuccess)

    JSON.parse(response.body)
  rescue StandardError
    nil
  end

  def error_response(text)
    MCP::Tool::Response.new([{ type: "text", text: text }], error: true)
  end
end
```

Like every tool in this SDK, `GetAlerts` subclasses `MCP::Tool`, describes itself with class-level declarations, and runs its logic in the `call` class method. It gets the helpers through `extend HelperMethods`. The method begins:

```ruby
def call(state:, server_context: nil)
  state_code = state.upcase
  data = make_nws_request("#{NWS_API_BASE}/alerts/active/area/#{state_code}")
  return error_response("Unable to fetch alerts for #{state_code}.") unless data.is_a?(Hash) && data["features"]
  # success path follows
end
```

Suppose `state` is `"ca"` and the API answers with a non-success status. The helper returns nil, just as it would after an exception. Because nil is not a Hash, `call` returns an error result reading "Unable to fetch alerts for CA."

The `error: true` argument is essential. This tool declares an output schema, which obliges it to return conforming structured content, so a bare text result would not be acceptable on failure. An error result is, because output schema validation exempts it.